# Decision guide: ending a tool runner's run in the TypeScript SDK

The `BetaToolRunner` returned by `anthropic.beta.messages.toolRunner()` in the Anthropic TypeScript SDK can stop in several ways. The choice matters most when you have scheduled a compaction, the replacement of the history by a summary, with `runner.compactBeforeNextTurn()` under the `compact-2026-09-04` beta.

**You need to stop from outside the loop, such as on a timer.** Use an `AbortController`. Pass `{ signal: controller.signal }` as the second argument of `toolRunner()` and call `controller.abort()`. The signal reaches the runner's API calls and, through the `BetaToolRunContext`, the `run` methods of your tools.

**The runner already exists when you decide it should be cancellable.** Attach or change the signal afterwards:

```ts
const controller = new AbortController();
runner.setRequestOptions({ signal: controller.signal });
setTimeout(() => controller.abort(), 5000);
```

**You want to leave from inside the loop.** You can `break`, but a pending compaction is then skipped.

**You rely on `max_iterations`.** If that limit ends the run after a turn with tool calls, the pending compaction is skipped too.

**You want a compacted history at the end.** Let the run finish by itself. When the current turn is the final one, the runner compacts and then stops. If a summary is returned, `await runner` and `runner.done()` give you the compaction response, so capture Claude's last reply inside the loop if you need it.

**The final turn might be cut short.** After a stop such as `stop_reason: 'max_tokens'`, the compaction is skipped with a warning when the turn has unexecuted tool calls or is still resumable. With the resumption beta, `resumption-2026-10-08`, the same holds if its last complete block is thinking or a server tool's call or result.